# Code review: `includeContext` in an MCP server that uses Sampling

**Change under review.** An existing Model Context Protocol (MCP) server uses the Sampling feature, and the change adds this field:

```
includeContext: "allServers"
```

**Comment 1: the value is Deprecated.** Both `"allServers"` and `"thisServer"` were deprecated as `includeContext` values in MCP specification revision `2025-11-25`. Swapping one for the other therefore fixes nothing. The migration path is to leave the `includeContext` field out altogether, or to set it like this:

```
includeContext: "none"
```

The deprecation is older than MCP's feature lifecycle and deprecation policy. These two values, like the HTTP+SSE transport, were already described as deprecated before the policy existed, and SEP-2596 reclassifies them as Deprecated under its transition provisions.

**Comment 2: Sampling itself is Deprecated.** Specification revision `2026-07-28` deprecated Sampling as a whole through SEP-2577. Its earliest removal, the point at which it becomes eligible to be removed, is the first revision released on or after 2027-07-28. The two `includeContext` values have no date of their own, since their earliest removal follows Sampling's. The migration path away from Sampling is to integrate directly with LLM provider APIs.

**Comment 3: what blocks the merge.** A Deprecated MCP feature remains part of the specification while it is scheduled for removal. New implementations SHOULD NOT adopt it, and existing ones SHOULD migrate before the earliest removal. This server already depends on Sampling, so that dependency can be handled as planned migration work. Adding `"allServers"` would be fresh use of a Deprecated value.

**Requested changes.** Drop the field or use `"none"` in this change, and open a task to replace Sampling with a direct LLM provider integration.